**Parsing session settings leniently**

Strict parsing that throws on any unexpected value or key is the wrong approach for one object in Claude Managed Agents (beta) session responses. A client should continue without failing when it meets a field it doesn't know there, or a `type` (`Type` for C# and Go) other than those it handles. The object is `async_tools`, named `asyncTools` in the Java and PHP SDKs and `AsyncTools` in the C# and Go SDKs. It describes whether the agent can keep working while tool calls run, and you enable that at creation with this value:

```json
{"type": "enabled"}
```